Taking a federated connection out of its bundle in Claude Tag starts on the **Bundles** tab, where the admin opens the bundle containing that connection. Its contents appear under **What's in it**, and the connection there has a **⋮** menu. The deletion ends with a confirmation step, a click on **Delete**, and the menu option that leads to it is called **Remove credential**.